An IT technician, Priyanka, is preparing a laptop for an intern who will work on Canopy, and she asks what has to be installed first.

The Canopy build plan answers this under its environment setup. The plan is `prompts/canopy/BUILD_PLAN.md` in anthropics/riv2025-long-horizon-coding-agent-demo, a repository built for the AWS re:Invent 2025 demo that is now archived and no longer maintained. It specifies a JIRA-like project management app with a React frontend and an AWS Lambda backend, and it names three prerequisites:

- Node.js 20+ installed for development
- pnpm or npm for package management
- A modern browser: Chrome, Firefox, Safari or Edge

Either package manager is acceptable, so Priyanka needs only one of the two. For Node.js, she checks that the installed version is 20 or later.